**Q: I've worked in credit for years and I want to know what actually gets combined in Moody's Credit MCP. What goes into the mix?**

Three components form the base, according to the Claude marketplace listing for Moody's Credit MCP. The first is entity information, such as financials, ownership and management. The second is the proprietary ratings and research of Moody's Ratings. The third is probability of default metrics. The listing says that all of these are enhanced by unstructured data, and its examples are company filings, earnings transcripts, news and macroeconomic trends. An assessment of a company can thus draw on its financials and rating together with its filings and earnings transcripts.